**Percentages in financial models under Anthropic's xlsx skill**

The `0.0%` format is what Anthropic's xlsx skill uses for percentages in financial models, with the values stored as fractions. A stored `0.15` renders as `15.0%`. Storing `15` instead would render as `1500.0%`. As with the skill's other financial-model conventions, this holds unless the user says otherwise or the existing file already does something else.